**Administrator role: resuming agents paused on a self-hosted Managed Agents server**

The administrator is the only role that can resume certain paused agents in self-hosted Claude Managed Agents. The rule covers two cases: an agent that risk detection paused, and an agent that an administrator paused. Risk detection is the server feature that reviews agent sessions and can pause an agent that meets a pause rule. Resuming doesn't exempt the agent from that rule, so if it still meets the rule, the next check can pause it again.